# How to page through a complete remote session transcript

These steps export every message of one remote session, such as a Cowork session in the cloud, with the Compliance API, which offers session transcripts to Claude Enterprise organizations only.

**1. Choose an order and a page size.** With no parameters, the messages endpoint starts from the oldest message and has a `limit` of 100. `order=desc` puts the newest first, and `limit` can go as high as 1,000.

```bash
curl --fail-with-body -sS -G \
  "https://api.anthropic.com/v1/compliance/apps/sessions/remote/cse_01WpQrStUvXyZaBcDeFgHjK6/messages" \
  -H "x-api-key: $ANTHROPIC_COMPLIANCE_ACCESS_KEY" \
  -H "anthropic-version: 2026-10-21" \
  --data-urlencode "limit=1000"
```

**2. Follow the pagination fields.** The scheme is the `page`/`next_page` one that the remote session list endpoint uses. Read `next_page` from each response and use it as `page` on the following request.

**3. Stop only on a `null` `next_page`.** Counting messages is unreliable, because the API closes a page early once the response reaches its size limit. A page shorter than the requested `limit` can have more pages behind it.

**4. Append messages as they arrive.** Each message's `created_at` is a commit timestamp. Neighboring messages may carry identical times, and a later message may carry a slightly earlier time, so sorting on that field can scramble the conversation. Keep the API's sequence.

**5. Handle 404 Not Found.** The endpoint gives this status when the session's status is `pending`, when the session does not exist or was deleted, and when it belongs to an organization that the Compliance Access Key cannot read.